A solutions architect has been looking at a support bot that sends each customer message through a router to one of several specialist agents. Before she proposes collapsing it, she wants to see what a finished version would look like.

The support-desk example in Anthropic's single-agent-loop-kit GitHub repository includes one. The example is built around Tamberwick Home, a made-up appliance retailer. Its starting system, in `app/`, is a router in front of six specialist subagents, each with its own prompt, tools and context. The `single_loop/` folder holds the same support agent after the whole migration plan: one loop, one skill, eight tools, one subagent called as a tool, and one handoff.

The example's README calls `single_loop/` one end state. If she plans to run the audit exercise, the runbook's prompt tells Claude Code not to open that folder until told to.